# Design note: storing conversation history that contains cleared system messages

**Context.** Our agent calls the Claude Messages API with Claude Opus 5.6 and sends status notices as turn-scoped system messages: `role: "system"` with `clear_at: "next_user_message"`, a beta enabled by the `mid-conversation-system-clear-at-2026-08-21` header. When a later user message arrives, the notice is *cleared*. It remains in the array, but the model stops receiving its text.

**Decision.** The history store is append-only. Each notice is built once, saved, and replayed verbatim.

**Why notices are not regenerated.** A notice that includes a timestamp or token count would differ if rebuilt from current state. The platform counts a cleared message as conversation history, so rebuilding it, dropping it or changing when it clears is an edit. On models with preserved thinking, that edit causes all later thinking blocks to fail the prefix check, and the request may be rejected with a 400 error.

**Why pruning has no token benefit.** Input tokens follow what the model receives. A cleared notice adds none to the usage reported in a response, and none to a token count.

**Cache effect of clearing.** We put the `cache_control` breakpoint on the turn that the notice follows. On the request that clears the notice, that breakpoint still matches, and so does any earlier one. Reprocessing is limited to the one assistant turn lying between the cleared notice and the new user message.

**Authored history is handled separately.** Few-shot examples and transcripts brought in from another system are ours to shape. A turn-scoped message there, once followed by an assistant turn and a user message, would never reach the model. We leave `clear_at` unset for text the model needs on every request and leave the message out otherwise. Conversations resent with Claude's returned thinking blocks keep every message unchanged, `clear_at` included.